"It's only one new field," says a server developer whose Model Context Protocol proposal is about to be finalized. He hopes a change this small can skip testing.

Size is not the criterion. SEP-2484 (created 2026-03-27, Final) considered requiring conformance tests only for "major" SEPs, the protocol's proposals, and rejected that because "major" is subjective. It uses observable behavior as the scope instead, which is objective: either a conformant peer can detect the change, or it cannot.

The developer should ask whether a conformant client could notice his new field. If it can and his SEP is Standards Track, a conformance scenario and its traceability file must be merged into the conformance repository before `Final`. Process and Informational SEPs are exempt, and so are Standards Track SEPs with no observable protocol behavior.